`ANTHROPIC_WORK_SECRET` is an environment variable for self-hosted workers in Claude Managed Agents (beta). It holds a work item's secret for its session, where a work item is the unit that a worker claims from the environment's queue. Setting it is your responsibility, because the `ant beta:worker poll` poller in the `ant` CLI does not set it. That differs from `ANTHROPIC_SESSION_ID` and `ANTHROPIC_WORK_ID`, which the poller does set for an `--on-work` script.